# Design note: handling failures after a session with async tools has started

Our service uses Claude Managed Agents (beta, header `managed-agents-2026-04-01`) with async tools. This note covers failures that arrive after creation has succeeded.

**`model_request_failed_error` needs diagnosis.** The error appears as an event on the session's stream, and its type covers failed model requests in general. The handler therefore can't assume one cause. With async tools, we check two specific possibilities.

*The Messages API refuses async tools.* The refusal can apply to the thread's model or to our organization. Recovery has two steps. First, interrupt the agent so that its open scripts end. Second, create a new session. The new session goes without async tools, or, when the model was the cause, it can use a supported model.

*The workspace disallows the session's inference geography.* The error's message won't say which geography is involved. Here the existing session is kept: we allow the geography again, then send a message.

**Choosing a model for the replacement session.** Creation with async tools validates more than one model. The API looks at the agent's model once configuration overrides are applied, and at the model of each predefined agent that the agent lists, whether or not the session ever starts it. The advisor's model isn't examined. Our recovery code needs supported models in all the checked places.

**Budget exhaustion is a separate path.** It shows up as a 400 when we send a `user.message` event to a session that has reached its budget. The operator raises the budget, whose amount is in cents ("500" is $5), or removes it.